**I'm new to this. A tool failed in Claude Code and my dashboard only shows "ShellError". Where is the actual message?**

`"ShellError"` comes from `error_type`, an attribute of Claude Code's `claude_code.tool_result` OpenTelemetry event. It is only a category string for a failed tool; `"Error:ENOENT"` is another example. The full error message lives in a separate attribute, `error`, and Claude Code includes it only when the `OTEL_LOG_TOOL_DETAILS` environment variable is set to `1`:

```bash
export CLAUDE_CODE_ENABLE_TELEMETRY=1
export OTEL_LOGS_EXPORTER=otlp
export OTEL_LOG_TOOL_DETAILS=1
claude
```

Without that variable, a failed tool's event still gives you the category but leaves out the message text.